Staff at an architecture firm upload bid documents and meeting recordings to Claude. The firm's developer wants to catch unreleased project names in them and starts building a file decoder for incoming prompts.

Prompts give that decoder nothing to work on. Under Inference hooks, a Claude Enterprise feature, Anthropic sends a prompt frame to the firm's AI security server before inference and waits for an allow or deny verdict or the timeout. A prompt frame never holds raw attachment bytes.

Its `attachment` block describes the upload through `file_name` (original name or path), `media_type`, `size_bytes` (the original file's size), and `text`. When available, `text` holds content such as extracted document text, an audio transcript, or link metadata, so the developer searches that field.

```json
{
  "type": "attachment",
  "file_name": "q2-report.txt",
  "media_type": "text/plain",
  "size_bytes": null,
  "text": "Q2 revenue grew 14% quarter over quarter..."
}
```